**Which requests can't go out without a resumption token?**

With the Resumable Messages beta enabled on the Claude API, the token is needed when `messages` ends in any of these:

- a server tool call
- a server tool result
- an incomplete `thinking` block

It's also needed on a message thread, when a continue request from a paused response has empty `messages`.

Leave the token off in those cases and you get a 400 `invalid_request_error` with `resumption_token_required` in `error.details.error_code`. Attach the token and resend. With no token available, continue without one: retry an earlier resuming request whose token is unexpired, start the turn again, or prepare the turn and add a `user` message. A request with a fallback credit token and no resumption token also returns this code, and its fix is dropping `resumption`.